**`sync_status`**

`sync_status` is the plugin marketplace field that reports how the most recent synchronization turned out. In responses from the Claude API's List Plugin Marketplaces endpoint (Claude Enterprise only), it takes one of six named values: `success`, `in_progress`, `failed_content`, `failed_transient`, `failed_auth` or `failed_limits`. Until a synchronization is first attempted, it is null. A `manual` marketplace, whose Plugins are uploaded rather than synchronized, therefore always shows null.

```json
"sync_status": "success"
```